# Exercise: taking access away on self-hosted Claude Managed Agents 0.20.0

**Scenario.** A team has retired its issue-tracker integration on self-hosted Claude Managed Agents 0.20.0. An engineer sent a session update that removed the tracker's MCP server, saw an error and moved on. The tracker's credential had been archived while the deployment ran 0.18.0. A downstream service identifies callers from session metadata in headers. What remains open?

**Finding 1: the agent still has the tracker.** In 0.20.0, an update must remove the MCP server and its toolset together. An update that removes only one returns `400`, and the agent keeps its access. Send the update again with both removals.

**Finding 2: the secret may still be stored.** Vaults and credentials archived before 0.20.0 can leave their secrets in the database or secret manager until you delete them. Deletion is valid before or after the upgrade. Earlier releases could also expose secrets, so check which ones to replace.

**Finding 3: identity can be faked.** Release 0.20.0 let a `developer` set session metadata to pose as someone else, which affects any service that trusts that metadata in headers or agent tokens. Limit the `developer` role to people you trust. A deployment with its own authorization service must update that service's rules and its settings as well. Otherwise the server doesn't start, or the rules permit more than intended.

**Finding 4: the remaining MCP tools deserve a trim.** Their input schemas can take up to 256 KiB more per model request than before 0.20.0, which can raise cost. A request that overflows the context window ends the session, so enable only the tools that the agent needs.